A QA team tests a ticket-booking backend on its own machines. To reproduce a double-booking bug, it has the agent fire two reservation commands that must collide.

Claude Managed Agents with async tools (beta, header `managed-agents-2026-04-01`) permits that collision without promising it. Calls made by the agent's scripts can run simultaneously, including calls that modify the same files, but the API gives no guarantee that a given pair will overlap. The test could pass merely because the commands ran in sequence.

In a self-hosted sandbox such as this team's, multiple `bash` calls can be open at once, and the worker decides which shell executes each. Check how your worker assigns shells, don't build a test on assumed overlap, and don't assume that writes to a shared file are kept apart.